**`meeting_assistant_stopped` and its `cause` field**

`meeting_assistant_stopped` is an activity in the Claude API's compliance feed (`GET /v1/compliance/activities`) recording that a member or the service stopped the Claude Meetings assistant. Its optional `cause` is absent when a member stopped it from the app. For a stop by the service, `cause` is `asked_to_leave` when someone in the call asked it to leave, `participants_not_verified` when it found someone outside the organization or could not read the participant list, `service_ended` for its other reasons, or `unspecified` for a reason that has no published value yet.